Thinking that stays on for every request, no way to force a tool call, and a reduced default effort level are what a developer meets, among other changes, after replacing `claude-opus-4-8` or `claude-opus-4-7` with `claude-opus-5-6` in Messages API code. The per-token price goes down in both cases. Omitting the `thinking` parameter does not turn thinking off on Claude Opus 5.6: adaptive thinking runs whether the parameter is absent or its type is `"adaptive"`.